Airfield Directory is a plugin listed in the Claude marketplace on claude.com. It is aimed at general aviation (GA) pilots and supplies airfield reports, fees and aviation data. The listing's tagline reads "Airfield Reports, fees and aviation data for GA Pilots," and its description opens by calling the plugin "Your AI co-pilot for flight planning." The marketplace page carries an Add to Claude button.